A folder of old invoices was run through a scanner and saved as PDFs that hold page images and no extractable text. Those files cannot serve as cited sources in the Claude API, whichever supported model (such as `claude-opus-5-6`) handles the request. The reason is that Claude's citations feature, which links claims to supporting passages, has no ability to cite an image. PDF files with text content are what the PDF document type for citations is best for.